# Decision guide: build a computer use environment or start from Anthropic's?

Claude's computer use is a kind of tool use in which Claude requests actions on a computer interface. Whatever route a developer takes, one requirement is fixed: there has to be a computing environment able to carry out the requested actions programmatically. The open question is where that environment comes from.

**You want to see computer use working and experiment with it.** Start from Anthropic's reference implementation. It handles the complex parts for you and provides everything needed to begin experimenting in a safe, contained environment. It lives in the Anthropic quickstarts repository on GitHub, next to a full setup guide.

**You assumed you had to write the infrastructure first.** You do not need to build it from scratch. The reference implementation already pairs a Docker container running Firefox with code that simulates keypresses and mouse movements.

**You are planning an environment of your own.** Use those two components as a picture of what must exist: a place where the interface runs, and code that executes the actions Claude asks for inside it. In Anthropic's version the first is the Firefox container and the second is the input simulation code.

**Your experiment would involve sensitive accounts or data.** Change the experiment. The chat panel of the reference implementation, titled Claude Computer Use Demo, warns never to give access to sensitive accounts or data, and running in a container does not remove that warning.